Kenji opened a draft pull request on Monday and waited for Claude's comments, which never came. Later, on a different pull request, he pushed a commit and saw the earlier result remain in place. He suspected that the integration was broken.

Both outcomes can be normal for Code Review, the Team and Enterprise feature in which Claude reviews GitHub pull requests. In repositories where reviews run automatically, opening or pushing to a pull request can start a review, except on drafts and forks. After some pushes, Code Review keeps the earlier result instead of running a new review.

When reviews run is a setting for each repository, and an Owner can change it. Whichever option is set, someone with write access to the repository can comment `@claude review` on a pull request to start a review.